**A "one-turn" reminder has done its job after one turn, so I can prune it from the messages I resend to Claude Sonnet 5.5, right?**

Leave it where it is. When your harness prompts Claude Sonnet 5.5 for a progress update during a long, quiet tool-calling turn, each reminder should remain in the conversation history on every later request. Keeping it there holds the prompt cache and preserved thinking intact.

This applies to reminders sent as turn-scoped system messages (in beta) after the latest tool results, such as "The user hasn't heard from you in a while: say in a few words what you're doing, then continue." Limit how many you send, stopping after two or three if the turn stays quiet, but don't remove the ones already sent.